**Questions and Answers: Korean Resellers in the Claude Partner Network**

*Which Korean companies were launch partners of Anthropic's reseller program?*
Samsung SDS, LG CNS, Megazone Cloud and SK AX. They launched alongside five partners in Japan: Classmethod, KDDI iret, NEC Corporation, Nomura Research Institute and Serverworks. As resellers, these companies sell Claude to their own customers.

*How did Anthropic describe the Korean market?*
KiYoung Choi, Anthropic's Representative Director of Korea, said: "Companies in Korea are moving quickly from testing AI to putting it to work across their businesses." According to Choi, the program gives reseller partners the training and support to help more organizations in Korea adopt Claude with confidence.

*What training and support does a reseller have?*
A partner's employees can build expertise with Claude and earn certification through Anthropic Partner Academy. The partner provides technical support to its customers, backed by Anthropic.

*What did the Korean partners say they would do?*
LG CNS said it will continue to bring Claude to customers across industries and businesses, "with a focus on agentic AI and agentic coding." Samsung SDS said that by combining Claude with its industry expertise it will help grow AI adoption in Korea.

*Was the program meant to stay at this size?*
No. In the announcement, Anthropic said it would add more partners and countries to the reseller program in the coming months.